**Why a landscape ad doesn't go to age review**

In the Claude Cookbook content moderation pipeline, the judged field `depicted_person_apparent_under_25` is null when an image shows no people, and null normally routes to review. A rule testing only that field would send every landscape shot to a human. Pairing it inside `all` with an assertion that `people_depicted` equals true makes the rule evaluate clear for creatives without people. The guide describes this as gating a judgment rule on its precondition, and this assertion is the gate:

```json
{"field": "people_depicted", "op": "eq", "value": true}
```